The Outreach plugin for Claude gives prospects, accounts, opportunities and users three lookup tools apiece: get by ID, search by name, and search by external ID, written `ext_id` in the tool names. The prospect set shows the pattern:

```
prospect_get_by_id
prospect_search_by_name
prospect_search_by_ext_id
```

Tools for the other record types follow it, for example `account_get_by_id`, `opportunity_search_by_name` and `user_search_by_ext_id`. The marketplace listing prints the user name search as `user_search_by_nam`.